# Design note: which Enterprise Frontier Safeguards choices can be reversed

Enterprise Frontier Safeguards (EFS) is in beta on Claude Platform. Three setup steps differ in how far they can be undone, and each changes something beyond its main purpose. Two of them involve Access Transparency, the feature that records access by Anthropic personnel to the data it covers.

**Organization access: reversible only through Anthropic.** Getting access switches on the Compliance API for the organization. EFS itself stays off in every workspace until someone turns it on there. An organization can't withdraw its own access and has to ask its Anthropic account team to remove it.

**Customer-managed key: irreversible.** Of the three steps, only this one is optional. A key that has been attached stays attached. Attaching it can turn on Access Transparency for good, and it disables some features, so confirm what changes with a key before committing.

**Customer-owned storage: partly reversible.** The bucket can be swapped for another, and the organization can stop using it. Stopping has a consequence, because the workspace then comes off EFS. This step can also turn on Access Transparency permanently. Each bucket should be planned for a single Anthropic organization.

Storage carries a staffing effect as well. Customer-owned storage works only with Anthropic Human Review turned off, which moves the review of Safety Cases to people inside the customer's organization. A design that includes the bucket has to include those reviewers.

Because the key and the storage can each enable Access Transparency permanently, skipping the optional key doesn't guarantee that Access Transparency stays off.